**Capacity in the grant-rfp-writer organization profile**

Capacity is a group of fields in the organization profile, the record that the grant-rfp-writer skill in Anthropic's Small Business plugin builds once and reads at every later step. The group covers annual budget or revenue, staff count, service area, bonding capacity, and insurance limits and carriers. It also holds audit status with the most recent audit date, the indirect cost rate and whether that rate is federally negotiated, and accounting system adequacy where a funder tests it.